Elena, a designer on a recipe app's team, has drawn small pictures to sit beside each cookbook that their server lists. She exported them as SVG and asks which format is sure to be supported wherever such pictures are shown.

In the Model Context Protocol (MCP) 2026-07-28 schema, a `Resource` (a known item the server can read) may carry an optional `icons` array of sized icons for the client to display in a user interface. Clients that support rendering icons MUST support at least `image/png` and `image/jpeg` (and `image/jpg`). They SHOULD also support `image/svg+xml`, which is scalable but requires security precautions, and `image/webp`.

```json
"icons": [
  {
    "src": "https://example.com/cookbook-icon.png",
    "mimeType": "image/png",
    "sizes": ["48x48"]
  }
]
```

PNG or JPEG is therefore Elena's dependable export, because SVG and WebP support is only recommended. These rules apply only to clients that render icons.